Small sample messages sailed through testing at a ski resort operator, so the Node.js screening service shipped with untouched settings. In the first week, conversations with a season's worth of lift schedules attached were turned away before any screening code ran.

That service receives Inference hooks requests, the Claude Enterprise feature in which Anthropic posts each governed conversation to the organization's server for an allow or deny verdict. A body can be as large as 64 MiB, and several common defaults sit far below that. Express `express.json()` defaults to 100 kB, and nginx `client_max_body_size` defaults to 1 MB.

The developer raises both limits so that a 64 MiB body gets through. A rejected body is treated as a webhook failure, and with **Allow the request** failure handling the prompt would go to the model uninspected.